**Glossary: image-pinning settings for an MCP tunnel behind a forward proxy**

These terms appear when a Claude Enterprise MCP tunnel is deployed from images rebuilt to trust a TLS-intercepting HTTP forward proxy's certificate authority (CA).

**Published digest.** A value beginning with `sha256:` that identifies the chart, the gateway image or the client image of a release. Look up all three, along with the chart version, on the MCP tunnel releases page. The registry is the wrong place, since older signed releases verify successfully as well. That page also lists the replacement for cosign's `--certificate-identity-regexp` when the signing identity changes.

**`gateway.image` (Helm).** The `values.yaml` key for your `tunnel-gateway` build, the image that runs the setup component and `mcp-proxy`.

**`tunnel.client.image` (Helm).** The key for your `tunnel-client` build. Both keys take a `repository` and a `digest`, placed inside the `gateway` and `tunnel` keys that the file already has. Set only those for images that you rebuilt, then render the chart and confirm that your digests appear.

```yaml
gateway:
  image:
    repository: registry.example.corp/tunnel-gateway
    digest: <digest>
tunnel:
  client:
    image:
      repository: registry.example.corp/tunnel-client
      digest: <digest>
```

**`imagePullSecrets` (Helm).** The place to list a pull Secret for your images. The Secret has to exist before you deploy.

**`PROXY_IMAGE` (Docker Compose).** The `.env` variable for your `tunnel-gateway` image.

**`TUNNEL_CLIENT_IMAGE` (Docker Compose).** The `.env` variable for your `tunnel-client` image. Each of the two is written as `<repository>@<digest>`, and you sign in to your registry on every host.